**Who adds the trace headers on a raw request?**

*Short version:* I build Claude API requests in Java with an `HttpRequest.Builder` rather than the Anthropic SDK. My OpenTelemetry span is active. What connects the API's spans to it?

Your code does. Without the Anthropic SDK, whether you use raw HTTP or another client, you inject the active span's trace context into the request headers yourself with the W3C trace context propagator:

```java
W3CTraceContextPropagator.getInstance().inject(Context.current(), requestBuilder, HttpRequest.Builder::header);
```

The three arguments are the current context (`Context.current()`), the request being assembled (`requestBuilder`), and the method that sets a header on it (`HttpRequest.Builder::header`). With that trace context in the headers, the Claude API spans connect to your application's own traces.